**Q: I ran the notebook from Anthropic's content policy enforcement cookbook and its evaluation covered only a few samples. I assume my copy of the data is incomplete?**

A small evaluation is the default behavior and doesn't point to missing data. The evaluation cell in `guide.ipynb`, the notebook in `capabilities/content_moderation` of the claude-cookbooks repository, is limited to 2 samples per domain unless you ask for more. That limit exists to keep the run cheap. To get the full evaluation table from the notebook, set:

```
RUN_FULL_EVAL=1
```

The separate script `evaluation/run_eval.py`, started from `capabilities/content_moderation/`, is the other route to complete results, and it runs the full 22-sample evaluation.